**I'm new to Mastodon and keep seeing "CW" on posts. I'm never sure how to word one. Does the Automations.app plugin for Claude help with that?**

CW stands for content warning, and the Mastodon Posts Skills - Automations.app plugin in the Claude marketplace includes a skill for it called `mastodon-content-warning-review`. The listing says that the skill drafts accurate, respectful Mastodon content warnings. It also distinguishes among four things: the CW text itself, sensitive-media treatment, local expectations and true confidentiality boundaries. Those four are treated as separate matters, so the wording of a warning is one question, the handling of sensitive media is another, and real confidentiality is another again. The skill is one of 12 that Automations.app bundles in the plugin.